**What happens when someone invites Claude to a new Slack channel after the default is off?**

*We turned off the org-wide Claude Tag switch. If a colleague creates a channel next month and adds Claude, do I need a job that catches it and disables it?*

Claude stays off there. Once an organization owner has turned off **Enable Claude Tag in Slack** in claude.ai, a channel that Claude is invited to later inherits that default.

Channels also inherit from their workspace, so complete the one-time audit: clear `enabled` on each workspace and unapproved channel that stores `true`. Having the owner turn on read-only mode stops people from enabling Claude by hand. You can clear the setting with the Claude Tag API, a beta for Claude Enterprise organizations only.